**Advanced > Sessions > Environment**, on a workspace's or channel's page in the Claude Tag admin settings, is where an admin chooses the environment (the sandboxed compute configuration) that sessions there run in. To broaden network access, the admin first creates an organization-shared environment with a more permissive level, then selects it in this setting. One exception applies: where Claude runs with channel-only access, as in a Slack Connect channel, an environment set on a scope has no effect.